**`container_upload` and the Files API**

A `container_upload` block is the part of a Messages API message that gets a file into the container used by the code execution tool, where Claude runs the Python it writes. It is the second of two steps:

1. Upload each file with the Files API, which gives back a file ID.
2. Put that file ID in the message, in a `container_upload` block.

The file is then loaded onto the container on Anthropic's side, and Claude's code can open it.